# Troubleshooting the `Artifact` tool in TypeScript Agent SDK sessions

The `Artifact` tool publishes a local `.html` or `.md` file as a hosted page, called an artifact, or lists the user's published artifacts.

**The `ArtifactInput` type exists, yet the session has no such tool.** Exported types do not mean an active tool. `Artifact` is off by default in Agent SDK sessions.

**Publishing is impossible from an API-key session.** A publish needs every one of the availability conditions for artifacts, and sessions that authenticate with an API key fall short of them.

**A publish has no file.** `file_path` is required whenever `action` is `"publish"` or is left out.

**A publish fails because another session published a newer version.** The failed call returns that newer content. Claude either merges its changes onto it or re-reads the artifact, then publishes again. The `force` field would overwrite and discard the other session's version, so it is a last resort, to be passed only when the user explicitly asks to discard that version.

**A publish with `capabilities` is rejected.** This field, which requires Agent SDK v0.3.235 or later, declares the runtime capabilities the page uses, keyed by capability name, such as the connectors the page may call. The artifact service validates it and refuses the publish when a named capability is one the account can't use or when its config is invalid. Passing `{}` clears a stored declaration, while leaving the field out of a redeploy keeps it.

**A listing stops at 25 artifacts.** That is the ceiling when `limit` is absent. Set `limit` to a value from 1 to 200; anything over 50 needs Agent SDK v0.3.292 or later.

```typescript
const longerList: ArtifactInput = { action: "list", limit: 50 };
```